Transcribing a two-hour council meeting is slow, and a local-news startup exposes that job to Claude as a custom tool. The Python developer wants to tell Claude at once that the job has started, without holding the call open until the transcript is ready.

On Claude Platform this pattern is an async tool: a slow tool call that is answered right away with `status: "running"`. It affects how the agent is built. The Claude SDK tool runner (beta), the helper that normally calls the API, executes tool functions and feeds results back, does not support async tools. It is the default for custom-tool agents on the Messages API, and async tools are one of the stated exceptions.

The developer therefore writes the agentic loop by hand for the transcription agent, making the API calls, detecting tool requests and sending results in her own code.